# The element chart compared with neighboring work products

In Anthropic's claude-for-legal repository, the `/claim-chart` skill of the `litigation-legal` plugin builds two kinds of chart: patent claim charts and civil element charts. Both map legal elements to pin-cited evidence. The skill explains its output partly by setting it beside four other skills.

| Skill | What it provides | How the chart relates to it |
|---|---|---|
| `corporate-legal:tabular-review` | The cell-level citation and verification-state pattern | The chart is a specialized tabular review built on that pattern |
| `ip-legal:infringement-triage` (patent mode) | The first-pass flag list | The chart is the full version that comes next |
| `litigation-legal:chronology` | The timeline | The chart is the proof matrix |
| `litigation-legal:brief-section-drafter` | Brief sections | The chart's supported rows often supply the facts |

The relationships differ in kind. With tabular review, the link is one of design: a claim chart or element chart takes over the way that skill cites individual cells and tracks their verification state. With infringement triage, the link is one of order, because the flags come first and the complete chart follows.

The last two links concern material moving in and out. A chronology arranges events in time, and one of its entries often becomes the evidence cite in a cell of the chart. At the other end, an MSJ brief (a brief on a motion for summary judgment) often has a fact section built directly from the rows that the element chart shows as supported.